# `safeguards_storage` compared with `transcripts_storage`

In the Anthropic Terraform provider (`anthropics/anthropic`, public beta), the `anthropic_beta_workspace` data source reports two storage destinations under its read-only `inference_data_privacy` attribute, which Terraform reads only when `betas` contains `efs-2026-10-01`. The two look alike, since each nests `external`, `internal` and `none`, but they cover different data, and `internal` has a different consequence in each.

| | `safeguards_storage` | `transcripts_storage` |
|---|---|---|
| What it covers | Data that Anthropic's safeguards systems retain for the Workspace | Copies of the Workspace's transcripts and its cases |
| `external` | The data goes to the External Storage that `external_storage_id` names | The copies go to the External Storage that `external_storage_id` names |
| `internal` | No External Storage, so the data goes to Anthropic's storage or, on a cloud provider's platform, to that provider's storage | No External Storage, so no copies are made |
| Timing | A recent change may not have taken effect yet | A recent change may not have taken effect yet |

Cases, in the right-hand column, are Anthropic's safety findings about the Workspace's transcripts.

The `external` row matches across the two columns: each attribute points to External Storage through an `external_storage_id`. The `internal` row is where they part. Retained safeguards data still has a destination under `internal`, either Anthropic's storage or the storage of the cloud provider whose platform is in use. Transcript and case copies have no destination under `internal`, because they are not made at all. Reading `internal` on `transcripts_storage` as "copies are kept by Anthropic" would carry the safeguards meaning over to an attribute where it doesn't hold.